**Q: UI state in the email agent demo isn't sticking. I save it, come back, and it's gone. Where do I look?**

State in the email agent demo (anthropics/claude-agent-sdk-demos) is stored in SQLite and is meant to survive across sessions, so work through three checks.

Start with the database: confirm that it has the `ui_states` table, and run the migration if needed. Next, verify that the state ID is consistent across your get and set calls:

```typescript
const stateId = 'my_state';
const state = await context.uiState.get<MyState>(stateId);
await context.uiState.set(stateId, newState);
```

Defining the ID once, as above, keeps both calls on the same value. Finally, read the state update logs in `.logs/ui-states/`, which sits under `agent/custom_scripts/`.